**Q: Swapping out our client-side compaction is one of the preserved-thinking fixes. Is it as low-risk as the rest?**

It carries more risk. Most fixes that keep Claude's `thinking` blocks valid are behavior-preserving by construction: they change how history is carried between requests, not what the model is told. Three kinds can change model behavior and need your eval:

1. Replacing a compaction scheme, which is your case.
2. Choosing to drop thinking at a boundary.
3. Changing what Claude is told or trusts, such as moving a file out of `system` or sending fewer reminders.

Run your eval, test suite or outcome checks on the new compaction scheme. One exception applies across the board: a safety fix never waits for the eval.